Connecting an existing adapter to a self-hosted CopilotKit runtime and rendering an agent's visual tools is the work left to application code once the Claude Managed Agents to AG-UI translation comes from upstream. That translation is in the npm package `@ag-ui/claude-managed-agents`. The project that does the wiring and rendering, with interactive finance charts drawn inline in the conversation, is the finance assistant quickstart at `managed-agents/copilot-kit-ag-ui` in Anthropic's `anthropics/claude-quickstarts` repository.